**Keeping the measuring stick fixed across rounds**

Scores from successive rounds on a Claude app mean little if the eval itself shifts underneath them. To guard against unreviewed edits, the `/claude-api hillclimb` runner will not launch when a tracked file differs from its state at the user's latest `--approve-harness` run. The check has a limit: it sees only the files it digests, which leaves the session allowlist for the runner command as the actual boundary. Tracked files are the runner script, the grader and everything else the eval command executes, listed relative to the repo in `_state.json.harness_paths`.